# Worked example: rotating a token for an Agent Proxy in Kubernetes

A team runs the self-hosted Agent Proxy in Kubernetes. A Claude Tag connector holds the secret reference `secret:example-api-token`, which points at an entry in the proxy's secrets file. That entry reads `file:/etc/agent-proxy-secrets/example-api-token`, a path mounted from a Kubernetes Secret, and allows `api.example.com`. The team has a new token and wants to retire the old one.

They reuse the command that created the Secret, with `--dry-run=client -o yaml` added and the output piped to `kubectl replace -f -` against the same context and namespace. Both additions come before `; unset TOKEN`. The token is pasted when the command waits, in the operator's own Bash terminal.

```bash
read -rs TOKEN && [ -n "$TOKEN" ] && printf 'Bearer %s' "$TOKEN" | kubectl --context '<context>' -n '<namespace>' create secret generic example-api-token --from-file=example-api-token=/dev/stdin --dry-run=client -o yaml | kubectl --context '<context>' -n '<namespace>' replace -f -; unset TOKEN
```

No restart follows, since the proxy picks up a changed `file:` value by itself. Inside a pod, though, the mounted file updates after a delay that can exceed a minute. The operator therefore checks the file's time in the proxy's container before testing, and before revoking anything:

```bash
ls -lL /etc/agent-proxy-secrets/example-api-token
```

Once the time shows the update, they open a new session on one of their runners and have it call a read-only path that returns 401 when no token is sent:

```bash
curl -sS -o /dev/null -w '%{http_code}\n' https://api.example.com/<path>
```

It prints 200, so the token works. Had it printed 401, they would have looked at the stored value, the `Bearer ` prefix and the connector's **Allowed websites** field. Only now do they revoke the old token, and they run the session test one last time.